Three of the four Anthropic-specific link checks in the Claude Cookbooks concern being up to date: Claude documentation links should lead to the latest versions, API documentation links should be current, and model documentation should refer to current models instead of deprecated ones. The fourth concerns GitHub links, which should use the correct repository paths. Claude receives these instructions for Anthropic content from the link-review command, the file `.claude/commands/link-review.md` in the anthropics/claude-cookbooks repository.